**Moving Claude workloads to a cloud platform and keeping batches**

*We send nightly summarization jobs to Claude in bulk, and our team may switch to accessing Claude through AWS or Google Cloud. Will bulk asynchronous submission still be an option there, and with the same models?*

It will, on the Anthropic offerings named here. Batch processing of Messages API requests is available, with all models, on three platforms: the Claude API, Claude Platform on AWS, and Claude Models on Google Cloud (Anthropic managed). Its status is stable on each of them. Check that the offering you adopt is one of those three by name. The feature is the Message Batches API, which accepts many Messages requests together and processes them asynchronously. It does not extend to Managed Agents, where batch processing is not available.